**Runbook: a startup check for a Go service that calls Claude**

**Purpose.** Catch a bad model setting when the service boots, before the first customer request.

**Background.** Models leave the Claude API over time. The Claude 1 and Instant models were retired on November 6, 2024. On January 21, 2025, Anthropic announced that Claude 2, Claude 2.1, and Claude Sonnet 3 were deprecated. A model name copied from an old config file can point to any of these.

**Dependencies.** The service uses Anthropic's official Go SDK, github.com/anthropics/anthropic-sdk-go. It first appeared in alpha on December 17, 2024, moved to beta on March 31, 2025, and had its first stable release on May 22, 2025. Confirm which release your build pins.

**Steps at boot.** All three use the Models API, which became available without a beta header on December 17, 2024.

1. Validate the configured model ID. If validation fails, stop the service and report the value.
2. If the config holds a model alias (an alternative name for a model), resolve it to the canonical model ID and write that ID to the log.
3. On failure, query the available models and print the list so the on-call engineer can pick a replacement.

**Manual review.** If the logged model is Claude 2, Claude 2.1, or Claude Sonnet 3, open a migration ticket and consult the Model deprecations page.